**Q: I went looking for an "archived" flag to set through `Beta.Agents.Update`. How is archiving a Claude Managed Agents agent done in Go?**

Archiving has its own method in the Anthropic Go SDK: `client.Beta.Agents.Archive`. It takes three arguments, which are the context, the ID of the agent, and an `anthropic.BetaAgentArchiveParams{}` struct that you can pass empty:

```go
_, err := client.Beta.Agents.Archive(ctx, agent.ID, anthropic.BetaAgentArchiveParams{})
if err != nil {
    panic(err)
}
```

The method returns two values. This snippet discards the first with `_` and checks the error. The ID is the one that `client.Beta.Agents.New` returned when the agent was created, so use the stored agent ID here. Unlike the `Update` call, which passes the current `Version` and the fields to change, this archive call supplies no version number.